An audit script at a logistics-consulting firm reports exactly 20 alert URLs registered with Anthropic, but the team's spreadsheet lists 24. The script makes a single plain HTTP call.

It's reading only the first page. Listing organization webhook endpoints, the URLs where Anthropic sends events about your organization (beta on the Claude API), returns up to 20 by default. `GET /v1/organizations/webhooks` on the Admin API offers two ways to see the rest.

Set `limit` to get up to 100 in a response. An organization can have at most 32 endpoints, disabled ones included, so a limit of 100 covers them all. Alternatively, page through the results: whenever `has_more` is `true`, take `last_id` from the response and pass it as `after_id` in the next request. Each request needs the `anthropic-beta: webhooks-2026-10-07` header.